**Answering a turn's tool calls with one user message**

When Claude requests tools in a turn, all the outputs go back together in one user message, however many calls there were. Before that message, the transcript needs Claude's own turn, added as `{"role": "assistant", "content": response.content}`. The closing step in Python is `messages.append({"role": "user", "content": tool_results})`, after which the Messages API is called again. The Claude Cookbook's manual zoom-tool loop fills `tool_results` with one entry per call, matched by the call's `id`. Each entry is a block of type `tool_result`:

```python
{"type": "tool_result", "tool_use_id": block.id, "content": result}
```